**Q: I changed my agent on Bedrock this morning and it's on version 3 now, but `created_at` still shows the date from weeks ago. Shouldn't a new version get a new creation time?**

No, that's the expected behavior. For an agent list item in Claude Managed Agents on Amazon Bedrock (beta), `created_at` records when version 1 was created, and it stays the same on every version. The timestamp you want is `updated_at`, which records when the version shown in that item was written.

Because List Agents (`GET /anthropic/v1/agents`) shows each agent's current version, `updated_at` on your agent gives the time version 3 was written, while `created_at` keeps pointing to the original. Both fields are date-time strings such as `2026-03-15T10:00:00Z`.